If your organization has proven a domain before, you don't need the ability to edit its DNS records when you publish a Sign in with Claude OAuth app (beta) hosted there. Otherwise, you do. Two more conditions apply in either case: the domain has to be your own, not one that a hosting service shares, and the address has to be entered through the **Appearance** tab or **Prove your domain**. All three concern the same setting, the app's homepage.